On the host behind a vending machine operator's restocking tools, port 8080 serves two things: `/mcp` for tool calls and `/debug` for engineers. The developer expects that only `/mcp` will become visible once the server is connected to Claude.

A route in a Claude Enterprise MCP (Model Context Protocol) tunnel doesn't filter that way. A route maps a name to a host and port, and it exposes each path on that host and port. `/debug` becomes reachable along with `/mcp`, both by Claude and by any process that can reach the tunnel's proxy.

Route only to MCP servers that require OAuth. The one other acceptable target is the authorization server that those MCP servers use, when sign-in needs it. The developer should review everything served on port 8080 and confirm that the restocking server requires OAuth before adding the route.